The Anthropic webinar "How finance teams use Claude Cowork" contains a hands-on demo in which Claude Cowork works through what Anthropic calls "real finance artifacts". Four are named: rolling forecast updates, variance commentary, flux analysis and board-packet assembly. The session is offered on demand, and the demo is one of the items Anthropic lists among the things viewers will learn from it.